**The `Tool` object in the Model Context Protocol**

The Model Context Protocol (MCP) schema, version 2026-07-28, describes each tool that a client can call with an interface named `Tool`. A client learns which tools a server has by sending a `tools/list` request. The server's result carries a `tools` array, and every element of that array is a `Tool`.

Only two fields are mandatory. `name` is a string, and `inputSchema` is a JSON Schema object describing the parameters that the tool expects. Six more fields may be added:

| Optional field | Type |
|---|---|
| `title` | string |
| `description` | string |
| `icons` | array of `Icon` |
| `outputSchema` | JSON Schema object |
| `annotations` | `ToolAnnotations` |
| `_meta` | `MetaObject` |

Three of the text fields look alike but serve different readers. `name` is meant for programmatic or logical use and is shown to people only as a fallback. `title` is meant for user interfaces and end users, so it should be easy to understand even for someone who does not know the domain's terminology. `description` is human-readable text that a client can use to improve the language model's understanding of the available tools; it acts like a "hint" to the model.

This definition uses all three:

```json
{
  "name": "get_weather",
  "title": "Weather Information Provider",
  "description": "Get current weather information for a location",
  "inputSchema": {
    "type": "object",
    "properties": {
      "location": {
        "type": "string",
        "description": "City name or zip code"
      }
    },
    "required": ["location"]
  }
}
```

Code refers to the tool as `get_weather`, a person sees "Weather Information Provider", and the model can be given the sentence about current weather information. With `title` and `description` removed, the object would still be a valid `Tool`.